Back from extended leave, a budget analyst finds that the Claude site she used in her browser no longer opens. Months of drafts and a project full of reference files lived there, and she assumes she will have to rebuild everything from memory.

She won't need to start over. Claude for Government Web is retired, but Anthropic still keeps its conversations, projects, and files so that users can import them. The Claude for Government Web import copies a user's own conversations and projects into Claude Desktop. She installs or receives Claude Desktop, chooses **Sign in with your organization**, makes sure the app is up to date, and runs the import herself. It isn't a complete record: files she added to a colleague's project, for example, are left out. In an organization the agency added, the import may also need enabling by Anthropic.